Years of records at an architecture firm are spread over a projects database, an internal timesheet API and a shared drive of drawings. Staff would like to ask, in plain English, who logged hours on the library renovation and where its latest floor plan is stored.

Claude's tool use is the bridge between natural-language requests and the existing systems that fulfill them, such as databases, internal APIs and filesystems. The developer describes each operation to the Claude API with a schema: query projects, fetch timesheets, list drawing files. Claude determines when and how to call them based on the conversation and returns `tool_use` blocks with arguments. The firm's code runs the query, HTTP call or file lookup and replies with `tool_result` blocks. Claude receives only the schemas and the returned results, never the implementation behind them.